Ingrid staffs an internal help desk and keeps a cheat sheet of Claude Code sign-in errors. An analyst sends her a screenshot containing the words `reached its time limit`, and nothing on her sheet matches.

The phrase is a variant of Claude Code's login expired error. On Claude Code v2.1.318 or later, when a saved claude.ai login has reached its time limit, both the `/login` message and the non-interactive message (shown with `-p` and in the Agent SDK) say `reached its time limit` instead. Otherwise those messages read:

```text
Login expired · Please run /login
Failed to authenticate: OAuth session expired and could not be refreshed
```

Ingrid can give the usual advice. In an interactive session, the analyst runs `/login`. For a `-p` command, the analyst runs `claude` in the same environment, completes `/login`, and reruns the command.